Each month a property manager named Dmitri needs a fresh duplicate of his inspection template, a Google Doc, placed in a building's folder. He also wants identifiers for some report files before those files are created.

The Google Drive API v3 has a call for each need, both listed in the google-drive-api skill's reference in the anthropics/claude-tag-plugins repository. `POST /files/{fileId}/copy` copies a file and works on Google Workspace files too, so the template qualifies. Its body is a File resource describing the copy, usually `name` and `parents[]`:

```
POST /files/{fileId}/copy
Content-Type: application/json

{"name": "March inspection", "parents": ["FOLDER_ID"]}
```

For the identifiers, `GET /files/generateIds` pre-allocates file IDs for later create calls. It takes the params `count`, `space` and `type`. Dmitri can request the IDs first and use them when he creates the reports.